**Q: My team just decided to try Zoom's Real-Time Media Streams, and honestly I have no idea where to begin. Is there a hello world or quickstart I can clone?**

There are three starting points among the official Zoom repositories listed by the partner-built Zoom plugin in Anthropic's knowledge-work-plugins repository. For Real-Time Media Streams, usually shortened to RTMS, `rtms-quickstart-js` is a Node.js quickstart. `rtms-developer-preview-js` is a hello world, which the list labels as a developer preview. `rtms-samples` holds the official RTMS sample apps, so it is the place to look when a single quickstart is not enough. Each is published by Zoom under github.com/zoom, for example github.com/zoom/rtms-quickstart-js.